A freelance developer is building a booking site where each tutor connects a personal Zoom account. He needs a configuration entry for the redirect address used during sign-in, and he wants to know where Zoom keeps the matching setting.

The environment variables hub in the Zoom plugin, part of the anthropics/knowledge-work-plugins repository, gives the common name for this entry:

```
ZOOM_REDIRECT_URI=
```

According to the hub, `ZOOM_REDIRECT_URI` is typically used by user-level OAuth apps, which is the kind of app the freelancer is writing. The value is found in Zoom Marketplace under the OAuth redirect/allow list, so he opens that list and puts the address shown there into his `.env` file. The hub only normalizes names; product-specific details sit in the `references/environment-variables.md` file of the plugin's `oauth` skill.